The `tabular-review` skill in Anthropic's `corporate-legal` plugin puts several confirmation steps ahead of the full run. It has Claude confirm which documents are in scope, which columns are wanted and where the output should go. Next, Claude builds a typed schema (the column definitions, each with a type that constrains the answer), writes it to `.review-schema.yaml` and confirms it with the user. A sample run on 3–5 documents follows, after which the schema is adjusted and confirmed once more.